A product marketer keeps a text file holding one long request: visit a competitor's site, check the latest blog posts, pricing page and careers section, then summarize what changed. Each week he finds the file and pastes the request into his browser assistant again.

Claude in Chrome, the extension for paid plan users on Chrome, can replace the text file. Once a workflow succeeds, or once he notices that he is repeating the same request, he asks Claude to save it as a skill, a saved workflow that Claude follows next time. From then on, he types `/` to select the skill and trigger the workflow instantly, for example one named `/competitor-scan`.

This depends on which side panel he has. Users who still have the classic side panel save the workflow as a shortcut instead of a skill.